Unlike the memory tool, which the Anthropic C# SDK creates with a bare `new MemoryTool20250818()`, tool search on the Claude API needs an object initializer. The developer must state the tool's type in that initializer. Tool search stays on the non-beta `client.Messages.*` path, and the class that needs its `Type` set explicitly is `ToolSearchToolRegex20251119`.

```csharp
Tools =
[
    new ToolUnion(new ToolSearchToolRegex20251119 { Type = ToolSearchToolRegex20251119Type.ToolSearchToolRegex20251119 }),
]
```